Agent Skills, Claude's modular packages of instructions and resources, are supported on twenty models across five families.

* Fable: `claude-fable-5-2`, `claude-fable-5-1`, `claude-fable-5`
* Mythos: `claude-mythos-5-2`, `claude-mythos-5-1`, `claude-mythos-5`, `claude-mythos-preview`
* Opus: `claude-opus-5-6`, `claude-opus-5-5`, `claude-opus-5`, `claude-opus-4-8`, `claude-opus-4-7`, `claude-opus-4-6`, `claude-opus-4-5-20251101`
* Sonnet: `claude-sonnet-5-6`, `claude-sonnet-5-5`, `claude-sonnet-5`, `claude-sonnet-4-6`
* Haiku: `claude-haiku-5-5`, `claude-haiku-4-5-20251001`